**Claude Code variables that only check whether they are set**

`CLAUDE_CODE_DISABLE_NONESSENTIAL_TRAFFIC`, `DISABLE_TELEMETRY`, `DISABLE_ERROR_REPORTING`, and `CLAUDE_CODE_TMUX_TRUECOLOR` are Claude Code environment variables that read only whether you set them. Any non-empty value turns the behavior on, and that includes `0`. The behavior goes off only when the variable is unset or set to an empty value.

```bash
export DISABLE_TELEMETRY=0   # non-empty, so the behavior is ON
unset DISABLE_TELEMETRY      # the behavior is off
```